`response.content()` is the starting point for reading the typed object from a `StructuredMessage<ContactInfo>`, the Claude Java SDK's response to a structured outputs request (one where Claude replies with JSON following your class). Stream the content blocks, flatten them to text blocks, take the first, and call `.text()` on it to get the `ContactInfo`. A simple class with public fields is enough as the schema.

```java
static class ContactInfo {
    public String plan_interest;
    public boolean demo_requested;
}

// response is a StructuredMessage<ContactInfo>
ContactInfo contact = response.content().stream()
    .flatMap(block -> block.text().stream())
    .findFirst().orElseThrow().text();
```